Google Cloud Storage, when chosen as customer-owned storage for Enterprise Frontier Safeguards (EFS, in beta), involves four things that you create in your own cloud account. They are the bucket, an encryption key, custom roles, and grants to Anthropic's accounts. Encryption of the bucket comes from the key, while Anthropic's access to the bucket comes from the grants.